Per-message effort, set with an `output_config` on a message, changes how many tokens Claude Sonnet 5.5 spends partway through a conversation and preserves the prompt cache. It is available on supported platforms only. One combination fails: when the thinking type is `between_tools`, which has the model respond without thinking first, a per-message `output_config.effort` at a different level returns a 400 error. Conversations that vary effort for each turn must use adaptive thinking, the default on Claude Sonnet 5.5.